**Logs show hundreds of preserved-thinking failures on Opus 5.5. Do we really have hundreds of bugs?**

Probably far fewer, since a per-request count overstates the damage. Preserved thinking on Opus 5.5 requires each `thinking` block to match the conversation that produced it. One edit to an earlier turn invalidates every thinking block after it, and the same stale block fails again on every later Claude API request that replays it.

Picture a single edit early in a long conversation. Each following request that resends the stale blocks adds another failure to your log, although only one thing went wrong. Group the failures by conversation and note the turn where each one first broke.